**Decision guide: is a research idea over-constrained, under-constrained or just right?**

The Goldilocks Test is Phase 3 of the Parameter Fixation Strategy in the scientific-problem-selection skill of Anthropic's Bio-Research plugin. It sorts a project by how many parameters are fixed, where a parameter is a defining choice such as the system, method or application.

**More than two fixed: probably too many.** The skill says most failure modes in ideation start here, with system, method and application all settled at the outset. This category fits if:
- a technique and an application are being forced together;
- everything fails when a single assumption fails;
- the attachment is to HOW more than to WHAT;
- the project sounds like "Use X to do Y in Z."

**Zero or one, and very broad: probably too few.** The skill's example is "I want to do impactful work in cell engineering," a statement wide enough to cause paralysis. This category fits if the scientist:
- feels paralyzed about where to start;
- can offer only a very generic project statement;
- is avoiding commitment;
- has decision fatigue.

For a scientist who feels stuck, the skill's advice is to fix one parameter and watch resourcefulness emerge, on the view that constraints focus creativity and do not limit it.

**One or two, well chosen: just right.** Here the constraints are creative ones. The scientist can articulate why this particular constraint matters, alternatives exist if one approach fails, and the constraint is energizing.

A count of one appears in two categories. A single very broad commitment falls under too few, while a single well-chosen one counts as just right.